A real-estate research app sends Claude to a listings site, runs the first browser calls and returns their results. It then tries to display a final answer, but the new response asks for more clicks.

With the browser use tool (`browser_toolset_20260801`) on the Claude API, one round is not necessarily the end. Claude reads what the application returned, which can be page text, accessibility trees, screenshots or tab state, and the response then takes one of two forms. If more is needed, it contains further member calls, the individual browser operations such as `left_click` or `read_page`, with `stop_reason` set to `tool_use`. The application runs them in order and answers each one again. Once the task is complete, Claude returns a text response for the user.

The app therefore needs a loop that repeats the run-and-return step until that text answer arrives.